**Q: Is there a log somewhere that shows who got denied when my key refuses to attach on Claude Platform on AWS?**

CloudTrail has it. When attaching a key for customer-managed encryption keys (CMEK) on Claude Platform on AWS still fails after you've checked the usual causes (the key policy, the key's state and location, and your own permissions), find the denied `kms:` event in CloudTrail. Look in the key's AWS account.

The event shows the calling principal. For cryptographic calls, it also shows the encryption context. Use those details to find the cause, fix it, and click **Save** again.